Every semester, a university's tutoring platform gets a new batch of student developers, and the staff engineer spends two days adding people, assigning roles and sorting them into workspaces by hand. She wants to script the whole turnover.

The Admin API on Claude Platform fits this job. Its endpoints sit under `https://api.anthropic.com/v1/organizations/*`, and they act on the Anthropic organization itself. It covers members and roles, invites, workspaces and workspace members, and API keys, which is most of her checklist. It also reaches rate limit reports, usage and cost reports, service accounts, workload identity federation (WIF) and customer-managed encryption keys (CMEK).

The Admin API does not send messages. The tutoring features that talk to Claude keep using the Messages API, and her turnover script is a separate program aimed at the organization endpoints.